**Efficient mode on Team plans**

Efficient mode isn't available on Claude Team plans. This is one of two current limitations of the new unified Claude experience for Team organizations, the experience that combines chat and Cowork and appears in Organization settings as Chat and Cowork unified. The other limitation is that organizations with zero data retention (ZDR) can't use the unified experience.